**Q: My TypeScript browser agent builds fine, yet even a plain click gets refused. What did I break?** *A teammate set `confirm` to null so the constructor would stop complaining about `file_upload`.*

That null is the cause. In the Claude TypeScript SDK's browser toolset class (beta), enabling `javascript_exec` or `file_upload` without `confirm`, the callable that approves or refuses each call, normally makes the constructor raise a configuration error. Passing `confirm: null` avoids that error, but the SDK then refuses every call to any member (browser action), including ordinary ones such as `left_click` and `navigate`. Supply a real function instead:

```typescript
import type { BetaConfirmContext } from "@anthropic-ai/sdk/helpers/beta/toolsets";

// askUser is your own function that asks a person
const confirm = async (ctx: BetaConfirmContext): Promise<boolean> =>
  ctx.member === "file_upload" ? askUser("Allow file_upload?") : true;
```

A real prompt should also show the page's URL and the call's input, escaped to printable ASCII.